**Q: Paying more for Claude Fable 5.2 gets me a bigger context window than Opus 5.6, right?**

A: It doesn't. Claude Fable 5.2 and Claude Opus 5.6 both offer 1M tokens of context and 128K tokens of max output. They are also alike in Moderate comparative latency and always-on adaptive thinking.

The spec differences are these:

| | Claude Fable 5.2 | Claude Opus 5.6 |
| :-- | :-- | :-- |
| Input / output per million tokens | $8 / $40 | $4 / $20 |
| Default effort (Claude API) | `high` | `medium` |
| Reliable knowledge cutoff | June 2026 | October 2026 |

Fable 5.2 costs twice as much, starts at a higher effort level, and has the earlier cutoff of the two.